A retired machinist is helping his grandson pick a way to estimate taxes through Claude. Before trusting any calculator, he wants to know whether the software behind it has handled real returns or is untested.

Aiwyn Tax, a plugin in the Claude marketplace that was formerly called Column Tax, speaks to that in its listing. The plugin estimates federal and state taxes with Aiwyn's tax engine, and the listing says that engine has "filed over 1 million returns." That figure is the listing's own claim, and it describes the engine's history of filed returns. What the plugin offers through Claude is described as an estimate: the grandson gives Claude his tax documents, such as W-2s, and gets a 1040 PDF back. The grandfather can weigh the figure of over 1 million returns with that in mind.